The launch-your-agent skill, Anthropic's Claude Code skill for building on Claude Managed Agents, lists memory limits that Claude should respect silently during the founder interview. A session can have at most 8 memory stores, and a store can hold at most 10,000 memories. Alongside those two numbers, the skill keeps memories as small, focused files.